The "Pedagogy mode" line is a required part of the output of the `client-letter` skill in the legal-clinic plugin (Anthropic's anthropics/claude-for-legal repository). It appears whichever posture applies, whether `assist`, `guide` or `teach`, the three teaching modes a supervisor's guide can set. The skill gives this wording: "**Pedagogy mode: [assist/guide/teach]** — set by your supervisor's guide. This means I [description of what the student did vs what the skill did]."